Five kinds of path need Content Security Policy (CSP) directives where the Zoom SDK requires them: script, connect, media, font and image. Adding those directives is the first of two steps. The second step is a repeat test with the browser console open, watching for policy errors that involve wasm (WebAssembly) or websockets. This advice comes from the partner-built Zoom plugin for Claude in Anthropic's knowledge-work-plugins repository, whose virtual-agent web troubleshooting guide lists it for the case where CSP blocks the SDK.